# Opt in, opt out, or neither: sorting four Claude Platform changes

Some releases wait for a developer to switch them on, and others take effect without any action. Four changes from December 8–10, 2026 illustrate the difference.

## Opt in: async tools in Claude Managed Agents

This beta, launched December 9, lets an agent keep working and respond to messages while its tool calls run. It is turned on at session creation:

```json
"async_tools": {"type": "enabled"}
```

Enabling it changes how the client answers tool calls.

## Opt out: spans for Message Batches

As reported December 10, the Claude API emits `anthropic.messages.create` tracing spans for the requests in a Message Batch when it processes them. A large batch can send many spans. With Full content, the destination setting that includes message text, the spans carry the requests' prompts and replies. To turn the spans off for one batch, send its create request with a `traceparent` header with the sampled flag off.

## A new restriction: telemetry destinations

Telemetry destinations are where spans are exported. From December 9, API keys from the Claude Console, including Admin API keys, could only view and test them. Adding, changing, disabling, or deleting one takes the Console, an admin sign-in to the `ant` CLI, or a service account's `org:admin` token. With a sign-in or a token, the key variable stays unset:

```bash
unset ANTHROPIC_API_KEY
```

## A gradual rollout: more Activity Feed data

Starting December 8, Compliance API keys restricted to one organization began returning sign-ins, sign-outs, and changes to the parent organization's security settings. Parent organizations received the change gradually, and their own keys returned the same activities as before.